**Q: Which OpenSSH version does Claude Desktop need on Windows, and how do I check mine?**

Version 9.4 or later of Microsoft's OpenSSH client. Open PowerShell and run:

```powershell
ssh -V
```

The output has to contain two things: the text `OpenSSH_for_Windows_` and a version of 9.4 or later. Do the check in PowerShell, since Claude Desktop doesn't use the `ssh` in Git Bash or WSL.

The check matters when Desktop shows messages such as `ProxyJump isn’t supported` or `Host key can’t be checked`, which mean that it's connecting with its built-in SSH client instead of Microsoft's. If the output shows anything else, install or update the client. A Microsoft Store install of Desktop also needs replacing with one from the Desktop page's download buttons.